**Field spellings for Enterprise Frontier Safeguards customer management, by SDK language**

Engineers at a platform that provides Enterprise Frontier Safeguards (EFS) to its customers meet the same few names in every SDK, spelled differently.

| Name | Java | PHP | C#, Go |
| --- | --- | --- | --- |
| `user_profile_id` (query parameter) | `userProfileId` | `userProfileID` | `UserProfileID` |
| `transcripts[].user_profile_id` | `transcripts[].userProfileId` | `transcripts[].userProfileID` | `Transcripts[].UserProfileID` |
| `enabled_events` | `enabledEvents` | `enabledEvents` | `EnabledEvents` |

C# and Go also write `programs.efs` as `Programs.Efs` and `programs.efs.status` as `Programs.Efs.Status`.

**`user_profile_id`** limits a poll for Safety Cases to one customer. Because the filter can miss a case, verify by listing without it and comparing `transcripts[].user_profile_id` yourself.

**`enabled_events`** subscribes an organization webhook endpoint through the API; include `user_profile.program_status_updated` to hear about status changes. Only Claude Platform has organization webhooks, and an organization approved to offer EFS usually has no access request to make. A 403 or 404 error at registration is covered by the webhook registration fixes.

**`programs.efs.status`** sits on the customer's user profile. The value `rejected` tells you to move that customer's traffic off EFS.

**An empty `programs.efs`** appears as `null`, as `None` in Python and Rust, as `nil` in Ruby, and as `Optional.empty()` in Java. It is normal once you have removed the customer's eligibility mark. With the mark still in place, follow "A customer has no status." When a feature you rely on reads `inactive` and you didn't remove the mark, ask your Anthropic account team.

One exception crosses all languages: for a customer who gets zero data retention (ZDR) instead of EFS, the rules for stopping ZDR replace the `rejected` and `inactive` handling.